**Terminal line limits and long Agent Proxy secrets**

On macOS a terminal truncates a typed or pasted line at 1,024 characters, and on Linux at 4,095. A long value pasted that way, for instance the base64 text of a private key, can lose its end. Feed such values through standard input from a pipe or a file, and keep typing or pasting for short tokens. Whatever the length, supply the value yourself and keep it off command lines and out of chat. These rules apply when you store secret values for the self-hosted Agent Proxy used with Claude Code.